**The srt violation monitor on Linux**

The violation monitor of Anthropic Sandbox Runtime (srt) takes its filesystem lists at `initialize()` when running on Linux. Commands work on a different schedule, because srt looks at what exists on disk each time a command is wrapped with the sandbox. As a result, a folder created after `initialize()` counts for the commands wrapped after its creation, but the monitor does not learn of it.